Under `auto`, one of three permission policies in Claude Managed Agents (beta), no tool call runs until the server has evaluated it. The server weighs context such as which tool is involved, the input of the call, the calls that the agent made earlier, and your intent, meaning what you have asked for. Since the decision rests on that context and not on the tool name alone, a pair of calls to one tool can end differently.